**`output_config.task_budget` on a `fallbacks` entry**

`output_config.task_budget` on a Claude Messages API `fallbacks` entry controls token budget tracking for that substitute model's attempt. With the `server-side-fallback-2026-07-01` beta header, an entry that leaves it out uses the request's `task_budget` when the fallback model accepts a task budget of that size. The attempt runs without a task budget if the request sets none, if the model doesn't accept it, or if the entry sets `task_budget` to `null`.

```json
{
  "fallbacks": [
    {"model": "<substitute model>", "output_config": {"task_budget": null}}
  ]
}
```